**Worked example: tools for a support agent on Claude Managed Agents (beta)**

A support agent reads customer tickets, drafts replies, consults a help center and looks up orders. The agent toolset, `agent_toolset_20260401`, starts with all eight built-in tools on: `bash`, `write`, `edit`, `read`, `glob`, `grep`, `web_fetch` and `web_search`. This agent needs three of them. The Python definition below turns everything off with `default_config.enabled` and turns those three back on in `configs`.

```python
tools = [
    {
        "type": "agent_toolset_20260401",
        "default_config": {
            "enabled": False,
            "permission_policy": {"type": "always_ask"},
        },
        "configs": [
            {"name": "read", "enabled": True,
             "permission_policy": {"type": "always_allow"}},
            {"name": "write", "enabled": True,
             "permission_policy": {"type": "auto"}},
            {"name": "web_fetch", "enabled": True,
             "allowed_domains": ["help.example.com"],
             "permission_policy": {"type": "auto"}},
        ],
    },
    {
        "type": "custom",
        "name": "lookup_order",
        "description": "Look up one order by its ID. Returns the status, the items, and the delivery date.",
        "input_schema": {
            "type": "object",
            "properties": {
                "order_id": {
                    "type": "string",
                    "description": "The order ID from the ticket",
                },
            },
            "required": ["order_id"],
        },
    },
]
```

A permission policy decides how a call is handled: `always_allow` runs it, `always_ask` holds it for approval, and `auto` lets the server allow, deny or pause it. Because `default_config` carries `always_ask`, a tool enabled later with no policy of its own waits for approval.

`auto` is enough for `write` and `web_fetch` here. If a ticket steers the agent toward them, the agent can only change files in the sandbox or open pages on `help.example.com`.

Orders go through `lookup_order`, a custom tool, which means your application executes it. The order API key stays in the application, so the agent has no use for `bash` or a credential. The tool keeps the custom tool default, `always_allow`, since it only reads and the application checks each call, for example by confirming that the order belongs to the person who sent the ticket.